An open tool-use block in a stream marks a limit of server-side fallback, the Claude API beta (`server-side-fallback-2026-07-01`) that retries refused requests on another model. A refusal that arrives while such a block is open is not retried by the API, so the response remains a refusal. The client has to send the retry itself and redeem the fallback credit.